# Design note: an activity panel for a multiagent session

This note covers a panel that displays events from a Claude Managed Agents (beta) session in which subagents work on their own threads beside the primary thread.

**Progress indicator.** `agent.thinking` drives a simple activity light. The event reports that the agent is moving forward via extended thinking, and its fields are limited to `type`, `id` and `processed_at`, so the panel has no thinking text to render.

**Responses.** An `agent.message` event is an agent response, and its `content` is an array of text blocks or redacted blocks. The renderer handles both. For a `BetaManagedAgentsRedactedBlock`, it shows a marker, since the block stands in for content withheld by Anthropic model policy.

**Subagent labels.** An `agent.custom_tool_use` or `agent.mcp_tool_use` event with `session_thread_id` set was cross-posted from a subagent's thread onto the primary thread's stream. On the thread's own events the field is empty. The panel uses it as a label only and never returns it. Routing depends on ids: the server matches `user.custom_tool_result` by `custom_tool_use_id` and `user.tool_confirmation` by `tool_use_id`.

**Calls that end early.** A custom tool call can be closed by the server before the client has replied, for example at an interrupt. The sign is a result for that `agent.custom_tool_use` id, not sent by this client, appearing on the thread that made the call. The panel's backend therefore records which results it sent itself. On seeing any other result for a pending id, it treats the call as over: it does not start the tool, it stops the tool if already running, and it sends no further confirmation or result for that id.